The comps-analysis skill in the market-researcher plugin of Anthropic's financial-services GitHub repository lists four steps for Claude to take before building a comparable company analysis. The first is defining a peer group of truly comparable companies, with similar business model, scale and geography. The second is choosing the right period: LTM (last twelve months) smooths seasonality, and quarterly figures show trends. The third is standardizing units upfront, such as millions versus billions, and the fourth is mapping data sources so the origin of each number is known.